**Is there a guided way to build my first managed agent?**

*Total beginner. I have an idea for an agent and no clue how to turn it into Claude Managed Agents configuration. Can something walk me through it?*

Run this command:

```
/claude-api managed-agents-onboard
```

It starts an onboarding interview for Claude Managed Agents. You begin by describing the agent you want, including what it does and what kicks it off. From your description you get a proposed agent config to react to, not a long questionnaire. The interview then moves to the environment the agent runs in and ends with a live test session, meaning a real run of the agent. Credentials are flagged when they become relevant and collected once, at session setup.